Why does a 1092x1092 px image cost exactly 1,521 tokens on Claude? Each side divides evenly into 39 blocks of 28 pixels, and 39 × 39 is 1,521. Sides that do not divide evenly round up, which is how 200x200 px reaches 64 and 1000x1000 px reaches 1,296. All three images pass through unresized on both of Claude's resolution tiers, standard and high-resolution. The 28×28-pixel blocks being counted are called visual tokens, computed as `⌈width / 28⌉ × ⌈height / 28⌉`.